**Can I compute the Merkle proofs on my side instead of relying on proofs Anthropic returns?**

Yes, the format is designed for that. The Access Transparency transparency log (beta, read through the Compliance API) follows [C2SP tlog-tiles](https://c2sp.org/tlog-tiles), an open specification. It serves a log as signed checkpoints together with tiles, which are static, cacheable pieces containing hashes and entries. A client can fetch those hashes and compute every proof itself. Because Anthropic's log follows the specification, tooling built for tlog-tiles can parse its checkpoints, tiles, and proofs. If you already have a parser written for that standard, you do not need a vendor-specific one. The log's endpoints and response shapes can still change during the beta.